**Breaking a replay-then-404 cycle**

Logs that show create, 404, create, 404 on successive turns suggest a conversation that the Claude API may be unable to store as a message thread (beta); very large conversations are one example. The way out is to send the conversation with no `thread` field at all. The SDK thread helper keeps replaying each turn unless told otherwise at creation. The value to give it is `continue_unthreaded` (Ruby `:continue_unthreaded`, Java `CONTINUE_UNTHREADED`, C# `ContinueUnthreaded`, Go `BetaMessageThreadUnsupportedRequestBehaviorContinueUnthreaded`), and the option is `unsupported_request_behavior` (TypeScript, Java, PHP: `unsupportedRequestBehavior`; Go, C#: `UnsupportedRequestBehavior`).